Marta runs a Model Context Protocol (MCP) server that many teams already use through text-only clients. She wants to add an interactive dashboard, but she worries about those existing clients, and she has been assuming that any MCP client will simply display the new screen.

MCP Apps, the extension that lets MCP servers deliver interactive interfaces to hosts, speaks to both points. Under SEP-1865 (created 2025-11-21), it is optional and backwards-compatible. Being optional, it is not something every client can be assumed to support: it must be explicitly negotiated between clients and servers through MCP's extension capabilities mechanism.

Marta's server should therefore rely on the dashboard only where that negotiation has taken place. The full MCP Apps specification in the `modelcontextprotocol/ext-apps` repository has a Capability Negotiation section. SEP-1865 itself is a historical record, and the current MCP specification is authoritative.